**Should harness errors go in results.jsonl?**

*For completeness I write every outcome of my Claude app eval to `results.jsonl`, tool exceptions and API errors included. After a restart, those errored cases never run again. What did I do wrong?*

Those rows occupy the `(case, rep)` slot, the key for one repetition of one case. Resume skips whatever is already written there, so it treats the errored cases as done and never re-runs them.

Split outcomes by kind. A graded outcome, such as a refusal, stays in `results.jsonl` with its failure class recorded in `grade` or in the row's `meta`. A harness failure, where nothing scorable came out, can go in a separate errors sidecar file, `errors.jsonl`, leaving the slot empty for the next resume.